**Where `[claude-code:unrecognized_model]` is written**

The `[claude-code:unrecognized_model]` line, which Claude Code emits when it requests a model ID it doesn't recognize, has two destinations. In non-interactive mode with `-p`, it goes to stderr under every `--output-format`, which leaves stdout parseable without filtering the line out. In an interactive session or a background session, it goes to the debug log. Running with `--debug` captures that log at `~/.claude/debug/<session-id>.txt`.